**Different kinds of tickets, one overloaded prompt**

Hannah runs support for a software company. Her developer built a single prompt that tries to cover every sort of incoming ticket, and each new category makes it longer. She would prefer that every ticket reach instructions written for its own kind of problem.

The pattern for this is routing, shown in the Claude Cookbook notebook "Basic workflows", which Anthropic published on December 19, 2024. Routing dynamically selects a specialized LLM path based on the characteristics of the input. Customer support ticket handling is the notebook's example use.

In practice, Hannah's developer writes one specialized prompt per support team. A first model call looks at the ticket and chooses a team, and a second call answers with that team's prompt. The approach trades cost or latency for potentially improved performance. The notebook's Python version is a concept sample, not production code.